**Engineering Ticket: Rulebook Lookup for a Board Game Café's Claude API Bot**

**Summary.** Guests want rules questions settled at the table. The café owns several hundred rulebooks.

**Rejected approach.** Fine-tuning, meaning further training of the model on the rulebooks, is not something the Claude API currently offers. Anyone interested in exploring it should raise the matter with our Anthropic contact. This ticket does not depend on that.

**Chosen approach.** Use retrieval augmented generation (RAG), in which documents from an external collection are fetched at runtime and passed to the model.

**Required sequence for each guest query**
1. Use the guest's prompt to retrieve relevant rulebook passages. This step must come first.
2. Place the passages in the context window along with the guest's original wording.
3. Let the model use the passages to guide its reply.

**Open question.** Who performs step 1? Our backend can, since RAG does not require the model to retrieve anything. Alternatively, the model can retrieve the data itself through tool use with a retrieval function.

**Constraint: context window.** The window is the amount of text the model can look back on while writing, in effect its working memory. It is not the training corpus. More room allows lengthier and more complex prompts, whereas a small window might struggle with long prompts or lose coherence over an extended conversation. A table may chat through a four-hour game, so test long sessions.

**Constraint: latency.** If replies are slow, investigate each factor that can contribute:
- the size of the model
- hardware capabilities
- network conditions, including the café's connection
- how complex the prompt is
- how complex the generated response is